`Anthropic::MessageParam` is one of the classes that the Anthropic Ruby SDK offers for typesafe request parameters under Sorbet, the Ruby type checker. The SDK ships comprehensive RBI definitions (Sorbet's type definition format) and has no dependency on `sorbet-runtime`. Plain hashes work in the same positions, but they are not typesafe.

```ruby
anthropic = Anthropic::Client.new
anthropic.messages.create(
  max_tokens: 1024,
  messages: [Anthropic::MessageParam.new(role: "user", content: "Hello, Claude")],
  model: Anthropic::Model::CLAUDE_OPUS_5_6
)
```